# How to keep per-platform settings for Claude Fable 5.2 in one codebase

An application that runs on both Amazon Bedrock and another platform, such as the Claude API, needs platform-specific values in two places when it adopts Claude Fable 5.2. If it uses the advisor tool, it also has a second model name to check.

**1. Select the model identifier.** Every platform other than Amazon Bedrock takes `claude-fable-5-2`. Bedrock takes an inference profile ID and serves the model only through the `bedrock-runtime` endpoint. In Python:

```python
model = "claude-fable-5-2"                           # all platforms except Amazon Bedrock
bedrock_model = "global.anthropic.claude-fable-5-2"  # example inference profile ID
```

**2. Select the computer use declaration.** Outside Bedrock, a `tools` entry of type `computer_20251124` gets a 400 error from Claude Fable 5.2. Declare the toolset instead, with no `name`, no display dimensions and no beta header, then update the agent loop for it:

```json
{"type": "computer_toolset_20260801"}
```

On Amazon Bedrock, Claude Fable 5.2 and Claude Mythos 5.2 accept the earlier `computer_20251124` tool. With the InvokeModel API, the request body carries the beta value in an array:

```json
{"anthropic_beta": ["computer-use-2025-11-24"]}
```

**3. Check the advisor's model wherever the advisor tool is used.** With this beta tool, the advisor has to be at least as capable as the executor, the model making the request. A Claude Fable 5.2 or Claude Mythos 5.2 executor accepts only Claude Fable 5.2 or Claude Mythos 5.2 as advisor. A configuration still naming Claude Fable 5.1, Claude Mythos 5.1 or any other model there returns a 400 `invalid_request_error`.